No flag in a Claude API response announces that an Anthropic-run tool is still waiting while client tools execute. Detection is a matter of comparing IDs. Any server call that has its result block in that response is finished and needs no action. A `server_tool_use` block with an `id` that no result block answers is still pending, and the MCP connector's `mcp_tool_use` block works likewise. That pending state is a deferred server tool call.